**Q:** For a union type in anthropic-sdk-rust, I was going to add `is_x()` and `as_x()` convenience methods for each variant. Surely those are welcome?

**A:** No. The CLAUDE.md of Anthropic's Rust SDK forbids helpers for what Rust can already say, so a variant of a union gets no `as_x()` or `is_x()`, and callers `match` instead. For the same reason, `From`, `TryFrom` or `Into` come before a custom name. A neighbouring principle reads "What cannot be right does not compile." Under it, a setter is on the struct of a variant, never on the enum, and a state that callers can see is a type or an enum, never a private flag.